**Brand Tone Skills - Automations.app: Describing and Recording a Brand Voice**

Brand Tone Skills - Automations.app is a plugin listed in the Claude marketplace on claude.com. It contains 12 independent AI agent skills, which cover brand tone strategy, voice and tone guides, messaging, on-brand copy, terminology, product microcopy, localization and consistency review. Three of these skills deal with finding out how a brand sounds and putting that knowledge into a form that can be used again.

The first is `brand-voice-audit`. It examines approved samples of a brand's writing and identifies the voice traits, language patterns and inconsistencies that recur in them. The skill keeps observed evidence separate from guesses. Voice discovery is one of its listed uses.

The second, `brand-voice-guide-builder`, produces a practical style guide for brand voice and tone. It works from four kinds of material: approved examples, audience needs, positioning and editorial rules. The plugin's listing recommends it when a team or an AI assistant needs a reusable standard for on-brand writing.

The third, `brand-voice-agent-handoff`, starts from a brand voice guide that has been approved. It converts that guide into concise, reusable AI writing context, templates and review instructions, and it is intended for passing brand rules to ChatGPT, Claude or other AI agents.

All three descriptions name approved material as an input: approved writing samples for the audit, approved examples for the guide builder and an approved guide for the handoff.